A platform engineer receives a ticket: let Claude answer deal questions from HubSpot in the company's channels. Having built integrations before, she starts looking for an MCP server address to register. A colleague says to skip that, since he already linked HubSpot to his own claude.ai account.

Both are thinking of a different mechanism. The HubSpot connector for Claude Tag calls HubSpot's HTTP API. It is not an MCP server, and it is not a member's personal claude.ai connector like the one her colleague set up.

What she needs is a private app token from HubSpot. She adds the connector under **Organization settings > Claude Tag > Claude's connectors** by clicking **Add** and choosing **HubSpot**, where **Allowed websites** is preset to `api.hubapi.com`. She also pairs it with the HubSpot plugin from Anthropic's plugin marketplace so that Claude knows how to call the API.